**People say the prefix check only looks at the bytes I send. So a URL string that never changes is safe?**

Not necessarily. On Claude models with preserved thinking, such as Claude Fable 5.2, the prefix check normally compares what you sent (`system`, `tools`, and messages before a thinking block) with the record from when the block was produced. A file sent by URL is an exception: the API compares what it fetched instead. If someone overwrites the file at that address, thinking that followed it can fail the check although your request is unchanged. On the Claude API, an MCP tool list is treated the same way, which is why code using the MCP connector must pin each server's tool list.